Browser support is enabled in the client, yet the Claude API answers with 401. One possible cause lies outside the code: certain settings at the organization or workspace level, zero data retention (ZDR) among them, block requests that come from browsers. The block applies even when the Anthropic TypeScript SDK client was created as `new Anthropic({ dangerouslyAllowBrowser: true })`. Those settings are worth checking when a browser call fails this way despite `dangerouslyAllowBrowser` being `true`.